**Q: I have an archived deployment, yet the `status` on my `anthropic_beta_deployment` says `active`. I assume that's expected and I should be looking at a different field?**

Yes, that is expected, and the field to check is `archived_at`. In the Anthropic Terraform provider, the read-only `status` of `anthropic_beta_deployment` has only two values, `active` and `paused`. Archived deployments report `active` with `archived_at` set to the time of archiving, and `archived_at` is null for a deployment that is not archived. For paused deployments, `paused_reason` explains why: it is non-null exactly when `status` is `paused` and null otherwise. The remaining read-only attributes are `id`, `created_at` and `updated_at`.